Rules for stopping a study intervention and rules for participants leaving a trial are written under two subheadings, 7.1 Discontinuation of Study Intervention and 7.2 Participant Discontinuation/Withdrawal from the Study. Both fall under a parent heading that is left without text of its own. In the NIH/FDA clinical trial protocol template kept in the anthropics/healthcare repository for Anthropic's clinical-trial-protocol skill, that parent is Section 7, "Study Intervention Discontinuation and Participant Discontinuation/Withdrawal."